**Q: We're drafting a study whose primary outcome is time to progression. How does Anthropic's clinical-trial-protocol skill size a trial like that?**

Time to progression, like survival, is a time-to-event endpoint, and the skill cautions that its sample size calculator, `scripts/sample_size_calculator.py`, may not support that type. When the primary endpoint is time-to-event, Step 4 of the skill (operations and statistics) tells Claude to use a pattern-based approach instead, drawing on similar trials found in the skill's Phase 1, and to add a disclaimer. This differs from continuous and binary endpoints, where Step 4 has Claude prompt the user for statistical parameters such as an effect size or group proportions. The skill lives in Anthropic's life-sciences repository.